Twelve tools make up the set that Claude gets for shopping through Supraise. Three names refer to carts: `create_cart`, `get_cart` and `update_cart`. Three refer to checkouts: `create_checkout`, `get_checkout` and `update_checkout`. The catalog appears in two names, `lookup_catalog` and `search_catalog`. The remaining four are `get_product`, `get_account`, `search_orders` and `create_surprise_plan`. All of them are listed for the Shopping by Supraise plugin in the Claude marketplace.